An auction house's developer has a leftover container that never connected after he tried to move the lot-catalog assistant onto a fresh credential. He wants to know why it failed, and he wants it gone.

The container is the second tunnel client, started while replacing an MCP tunnel connect token for Claude Enterprise on Docker Compose. Two commands handle it, in this order:

```bash
docker logs "$NEW"
docker rm -f "$NEW"
```

The first shows the cause of the failure, and the second removes the container. Both use `$NEW`, the variable holding the second client's container ID, which the switch set like this:

```bash
OLD=$(docker compose ps -aq tunnel-client)
docker compose up -d --no-deps --no-recreate --scale tunnel-client=2 tunnel-client
NEW=$(docker compose ps -aq tunnel-client | grep -v "$OLD")
```

Because the variable was set in that shell, he runs the cleanup there too. The old tunnel client keeps serving meanwhile.